# How to archive a federation rule with the Claude API

A federation rule lets an external OIDC identity exchange its token for an Anthropic OAuth access token. To retire one, call the Archive Federation Rule endpoint.

**1. Get the right credential.** The call needs an OAuth access token carrying the `org:admin` scope. You can obtain one by running `ant auth login --scope org:admin`, or through a workload identity federation rule. An Admin API key will not work here.

**2. Find the rule's ID.** The route is `POST /v1/organizations/federation_rules/{federation_rule_id}/archive`. Its one path parameter, `federation_rule_id`, is a string that names the rule you want archived.

**3. Send an empty POST.**

```bash
curl https://api.anthropic.com/v1/organizations/federation_rules/$FEDERATION_RULE_ID/archive \
    -X POST \
    -H 'Content-Length: 0' \
    -H 'anthropic-version: 2026-10-21' \
    -H "Authorization: Bearer $ANTHROPIC_API_KEY"
```

Despite its name, the `$ANTHROPIC_API_KEY` variable must hold the `org:admin` OAuth token from step 1. The `anthropic-version` header may be omitted.

**4. Check the response.** A 200 status comes with the `FederationRule` object. It has `"type": "federation_rule"` and an `id` such as `fdrl_01SDCCSbTxrXDpWc1phhtcfK`. Among its other fields are `archived_at`, `archived_by_actor_id`, `name`, `description`, `issuer_id`, `issuer_name`, `oauth_scope`, `token_lifetime_seconds`, `applies_to_all_workspaces`, `attributes`, `match` and `target`.

**5. Account for tokens still in use.** Token exchange through the rule ends immediately. Any token that the rule minted before you archived it stays valid until it reaches its expiry.